**How much data do we stand to lose if we back out a self-hosted Claude Managed Agents upgrade?**

Either no database records or everything written since your backup started, depending on the method. The upgrade's database migration can't be reversed, so the deciding question is whether the old release can run on the migrated database.

- **Redeploy** the old release when it accepts the migrated database. Every record is kept.
- **Restore** your database backup when the old release refuses the migrated database. All writes made after the backup started are lost.

Keeping records doesn't cover everything: if you redeploy 0.16.x or earlier, sessions that the new release served can fail or end afterward and can lose their `/workspace` files.